The manager of a coworking space is scripting a room-booking helper in Python and wants Claude to have every action the hosted calendar offers. She assumes each one must be listed and switched on.

With the MCP connector, a beta Messages API feature for remote Model Context Protocol (MCP) servers, no list is needed. An `mcp_toolset` requires just two strings: `type`, whose value must be `mcp_toolset`, and `mcp_server_name`. Since `enabled` defaults to `true`, those two fields alone turn on all of the server's tools.

```python
client = anthropic.Anthropic()

response = client.beta.messages.create(
    model="claude-opus-5-6",
    max_tokens=1000,
    messages=[{"role": "user", "content": "Is a room free at 3pm?"}],
    mcp_servers=[
        {
            "type": "url",
            "url": "https://example-server.modelcontextprotocol.io/sse",
            "name": "google-calendar-mcp",
            "authorization_token": "YOUR_TOKEN",
        }
    ],
    tools=[{"type": "mcp_toolset", "mcp_server_name": "google-calendar-mcp"}],
    betas=["mcp-client-2025-11-20"],
)
```

All tools includes destructive ones, and she can disable those later through the optional `configs` field.